Database schemas, format conversions and package interop stand between a biologist's question and its answer. Removing that toil, so the scientist keeps the design decisions and the interpretation, is the starting thesis of Anthropic's Claude Science app. The toil arises between six workflow archetypes that, in Anthropic's account, fill a biologist's day, and Claude Science covers all six: literature review, experiment planning, data management, data analysis, figure generation and scientific writing.